**Is an MCP tunnel mandatory for every private MCP server, even with a self-hosted sandbox?**

No. In a Claude Managed Agents self-hosted sandbox (beta), you can skip the tunnel by wrapping the MCP server as custom tools that your environment worker serves. The environment worker is the process on your own infrastructure that claims sessions from the queue, runs each tool call that Claude requests, and posts the result back.

An MCP tunnel controls how Anthropic reaches MCP servers in your network, whereas wrapped tools are served by your worker. A self-hosted session can also use a tunneled server, so both routes are open. Tool inputs and outputs still flow to Managed Agents on Anthropic's side, so that the model can receive results and decide what to do next.